**`sso_enabled`, `sso_claude_ai_enforced` and `sso_console_enforced`**

The Claude Compliance API reports single sign-on (SSO) through three Boolean entries in the response of `GET /v1/compliance/organizations/{organization_id}/settings`. `sso_enabled` says whether SSO is on, matching the admin setting "Single sign-on (SSO)". `sso_claude_ai_enforced` ("Require SSO for Claude") says whether SSO is required for Claude on every verified domain. `sso_console_enforced` ("Require SSO for Console") says the same for the Claude Console.